**I list a Claude Managed Agents workflow thread's events as soon as it's created and get nothing. Then I open its stream and I've missed the beginning. What's the reliable order?**

Reverse the two steps. In Claude Managed Agents (beta), a session thread's stream doesn't replay events from before you connected. A workflow run thread's event list can also be empty just after `session.thread_created`, since the server writes the thread's first event after that one. Anything written between your list call and your connection falls into the gap.

This sequence closes it:

1. Open the thread's stream at `/v1/sessions/{session_id}/threads/{thread_id}/stream`.
2. List the thread's events and keep their `id` values.
3. While reading the stream, skip every event whose `id` the list already returned.

The list supplies the past events, the open stream supplies the new ones, and the `id` check removes duplicates.